**One agent over time, as seen through `anthropic_beta_bedrock_agent`**

This timeline follows a hypothetical Managed Agents agent on Amazon Bedrock and shows what the `anthropic_beta_bedrock_agent` data source of the Anthropic Terraform provider (public beta) reports at each stage.

**Version 1 is created.** An IAM user makes the request. `created_at` takes the time of this event, and `created_by` records the caller under `iam_user_actor`, with `arn` holding the user's ARN at that moment and `iam_user_id` holding the user's unique ID. Other callers have their own forms. A `person_actor` has `issuer` (the identity provider) and `subject` (the person's subject at that provider), a `role_actor` has `arn` and `role_id`, and a `root_user_actor` has only `arn`. Had no creator been recorded, `created_by` would be null.

**Version 2 is written.** A lookup that omits the optional `version` argument now returns version 2, the most recent. Its `updated_at` shows when version 2 was written, whereas `created_at` and `created_by` are the same on every version and have not moved. Setting `version = 1` reads the original. The argument is a Number, and values below 1 are not allowed.

**The IAM user is renamed.** A rename changes the user's ARN and leaves the ID alone. Because `created_by.iam_user_actor.arn` reflects the time of the request, `iam_user_id` is the value that still matches the renamed user.

**The agent is archived.** Up to this point `archived_at` has been null. From here on it holds the time at which the agent was archived.